**Q: Middesk plugin for Claude, running a verification: how much does it handle?**

The plugin's `verify` component runs a Middesk verification end to end. As the listing in the Claude plugin marketplace describes it, the job has four parts. First, `verify` works out which checks the decision calls for. It also creates the business or finds the existing one, then places the orders in the right sequence, and finally reports the result. The plugin's other component, `lookup`, has a different role: finding businesses in the user's Middesk account and reporting on them.